**How does Update RBAC Group know which group to change?**

*New to this API. Do I pass the group's current name somewhere?*

You identify the group by its ID. The Claude API's beta Update RBAC Group endpoint takes a single path parameter, `rbac_group_id`, a string holding the ID of the RBAC Group to update. It goes at the end of the URL:

```
POST /v1/organizations/rbac_groups/{rbac_group_id}
```

An ID looks like `rbac_group_012rppKaSVsmTo6NqRDXQXNF`. The `name` in the request body is the name you are setting. The endpoint is available to Claude Enterprise organizations only, and it cannot modify groups provisioned by an identity provider (source type `"scim"`).